A developer at an insurance broker wrote one helper that asks every usage report for the same split by surface. One report rejects the request, and two others never show Office activity.

The `product` dimension differs among the Claude API's organization analytics endpoints. Get Skill Usage (`GET /v1/organizations/analytics/skills`, Claude Enterprise plan, `read:analytics` API key) uses `chat`, `claude_code`, `cowork`, `office_agent` and `chat_cowork_unified`. On `/plugins`, only `cowork`, `claude_code` and `chat_cowork_unified` occur, because those are the only surfaces with plugin attribution. On `/artifacts`, only `chat`, `claude_code`, `cowork` and `chat_cowork_unified` occur, since those surfaces create artifacts.

The rejection comes from `/apps/chat/projects`, which does not support the product dimension and refuses a `product` entry in either `group_by[]` or `filter[]`. His helper should leave that entry out for projects and keep a separate list of expected values for each endpoint.